Adaptive thinking is the answer to the Claude API error "effort cannot change when thinking is disabled on this model" whenever the per-message effort changes have to stay. The error's advice to "enable thinking" refers to this mode. A request selects it in one of two ways: by leaving out the `thinking` parameter, or by stating it explicitly.

```json
{
  "thinking": {"type": "adaptive"}
}
```

This setting replaces `{"type": "disabled"}` or `{"type": "between_tools"}`. The other fix, removing the effort change, suits only applications that can hold one level.